Since last week's model change, a pet-name suggestion widget seems to reason before answering, though nobody edited its request code. The only change was the model, from Opus 4.7 to Claude Opus 5. The TypeScript call to `client.messages.create` never had a `thinking` field.

That omission is the cause. On Opus 4.7, and on Opus 4.8 as well, leaving out `thinking` meant the request ran with no thinking. Claude Opus 5 has thinking on by default, so the same request runs adaptive thinking, exactly as though it carried `thinking: { type: "adaptive" }`.

A developer who wants the earlier behavior on Claude Opus 5 has to ask for it with `thinking: { type: "disabled" }`. Opus 5 accepts that only when effort (`output_config.effort`) is `high` or lower; at `xhigh` or `max` the Claude API returns a 400.